**Q: My understanding is that the corporate-legal `matter-workspace` skill won't look into my other clients' matters unless I change a setting. Have I got that right?**

You have. The skill, part of the corporate-legal plugin in Anthropic's claude-for-legal repository, states that it never reads across matters unless `Cross-matter context` is `on` in the practice-level CLAUDE.md, the file at `~/.claude/plugins/config/claude-for-legal/corporate-legal/CLAUDE.md`. A matter here is one client's or engagement's workspace. The rule follows from the skill's purpose: practitioners with multiple clients work across many matters, and, in the skill's words, "Context from one must not leak into another."